# Internal support thread: "I have the Slack channel ID, so what do I update?"

**Devin wrote:** I want to change Claude's settings for our release channel from Python. Slack says the channel is `C05HJKL6MNP` in workspace `T01ABCD2EFG`. Do I pass the channel ID straight to `update`?

**Platform team replied:** Those are Slack's IDs, and in the Claude Tag API they act as list filters. Updates use the API's own IDs, which start with `slch_` for channels and `slws_` for workspaces. List Slack Workspaces gives you the `slws_` ones. For a channel, look it up first:

```python
import anthropic

client = anthropic.Anthropic()

page = client.beta.organization.claude_tag.slack_channels.list(
    slack_workspace_id="T01ABCD2EFG",
    slack_channel_id="C05HJKL6MNP",
)

for channel in page.data:
    print(channel.id)
```

Save the printed `slch_` ID. Pass it as the first argument to `client.beta.organization.claude_tag.slack_channels.update`, with a `settings` dictionary that holds only the settings you're changing.

**Devin wrote:** Which key do I use?

**Platform team replied:** Put an Enterprise Admin API key in `ANTHROPIC_API_KEY`. The Claude Tag API is available to Claude Enterprise organizations only. It's in beta, and the beta header is `experimental-claude-tag-2026-10-21`.

**Devin wrote:** The call succeeds now, but the loop prints nothing.

**Platform team replied:** The list came back empty. The usual remedy is to set up the channel, which gives it a `slch_` ID. We're on a Slack Enterprise Grid, though, so look for the channel under the Grid's ID before you set anything up.

**Devin wrote:** It was under the Grid's ID. I've stored the `slch_` value, and the update went through.